**Q: IT says incognito is on for us, but I can't find it anywhere in Claude Desktop. Where do I click?**

Go to the home screen and look at the top right for a ghost icon. That button is **Use incognito**, and it starts an incognito chat, a conversation that stays out of your history and search and in which Claude doesn't use memory.

In Claude Desktop on third-party platforms (3P), starting incognito chats depends on your administrator setting `incognitoChatsEnabled` to `true`, since the key is off by default. The feature also needs version 20.10192.0 or later, because earlier versions don't recognize the key. If the ghost icon is missing, ask IT to confirm both the setting and your app version.